Fundamental Research Labs built a benchmarking infrastructure to measure AI performance on spreadsheet tasks. It consists of realistic, difficult Excel problems with verifiably correct answers. When the lab first launched its spreadsheet tool Shortcut, the best models it tested scored in the 4-to-5.5 range out of 10. Nico Christie, who leads Shortcut, reported that tasks failed roughly 70% of the time with model providers other than Anthropic.